A compromised CDN, meaning Anthropic's content delivery network under an attacker's control, is an impersonation threat to a Claude Enterprise MCP tunnel. It can steal both tunnel tokens, the connect token and the setup token, in transit, or it can steal an Owner's claude.ai session. The tunnel's TLS session doesn't stop such a CDN from adding its own certificate authority (CA) and receiving your requests.